Shorter sentences on workflow automation tasks were one change Anthropic saw in Claude Fable 5.2's output after adding a system prompt section on writing for low-context readers. Across agentic tasks, the same addition lowered the density of final reports and cut the semicolon count. The section is titled "Communicating clearly." Some products will need more than it provides, and their developers might append length guidance or name specific details that each report should contain.